Claude Tag, which brings Claude into a channel as @Claude, does not settle IT help requests that call for the owner's decision. The owner is the person responsible for deciding on those requests. For such a request, Claude Tag files one complete ticket that includes the context and assigns it to the owner. Filing requires the ticketing tool to be connected to the channel with write access, and the decision itself remains with the owner.